**Running agents under Legacy ZDR**

An organization that holds a legacy zero data retention (Legacy ZDR) arrangement and wants to use Claude Managed Agents under it has a single eligible option. No option exists under HIPAA readiness, for which no Managed Agents feature qualifies. The one form that Legacy ZDR does cover is self-hosted Managed Agents.